**Q: Our advisors keep asking for Claude for Financial Advisors, and I'm new to all this. What does Anthropic think a firm like ours should understand before hooking it up to our systems?**

Anthropic named three things in its description of the October 20, 2026 webinar "Claude for Financial Advisors: Your Cowork Security and Compliance Questions, Answered." In Anthropic's words, "you need to know exactly how client data is handled, what your admins control and how it fits your compliance obligations." The timing matters in that statement: a wealth management firm should have those answers before it turns on Cowork and before it connects Cowork to its CRM, custodian and portfolio systems. The webinar was announced as a session for answering the security and compliance questions that such firms had asked most.